**"This project can't move yet" in standalone Claude Design**

"This project can't move yet" appears in the banner at the top of a standalone Claude Design project when the project can't move to Claude even without the files that can't move. To resolve it:

1. Click "See what's in the way."
2. Fix what's listed.
3. Click "Check again."